**Decision guide: metadata endpoint or content endpoint for a project document**

The Claude API offers two sibling compliance endpoints for a single project document, and the choice between them depends on whether you need the words in the document.

| What you need | Endpoint |
|---|---|
| Facts about the document, with no content body | `GET /v1/compliance/apps/projects/documents/{document_id}/metadata` |
| The document text | `GET /v1/compliance/apps/projects/documents/{document_id}` |

**You need to read or process the text.** Call the path without the `/metadata` suffix. The metadata endpoint does not return content.

**You need to know how large the content is.** The metadata endpoint is enough. Its `size_bytes` field is a number, the size in bytes of the document content when encoded as UTF-8.

**You need to spot duplicates or compare against known hashes.** Use the metadata endpoint again. Both `md5` and `size_bytes` are computed over the UTF-8 encoding of the same text that the content endpoint serves. That lets a data loss prevention (DLP) consumer deduplicate documents or match hashes without downloading every document.

**You need the text of only some documents.** Combine the two. Request metadata first, use `md5` and `size_bytes` to decide which documents matter, and call the content endpoint for those alone. The same `document_id` goes into both paths.